Before typing a request to Claude in a Slack channel, consider who will read it. Every member of that channel should be treated as a reader of the whole thread, including the checklist and whatever results come back. That is the working assumption for Claude Tag, where tasks begin by tagging Claude in from Slack. If a matter is personal, move it out of the channel and into a DM, Slack's direct message.